After combining four product demonstration clips into a single video, the owner of a small bicycle shop has a practical question: where does the finished file end up, and how does he get a copy onto his laptop before a trade fair?

He used Video Merger, a plugin in the Claude marketplace that joins 2 to 10 videos from a MegaScenes library into one MP4. The plugin saves the merged MP4 back to the user's MegaScenes library, the same library that the original clips came from. It also provides a download link for the result. The shop owner can therefore look for the new video in his MegaScenes library, and he can use the download link to get the MP4 onto his laptop.